The settings form for a tabletop-game rules assistant builds Claude's reasoning options from independent dropdowns. Testers find that choosing "reasoning off" together with "hide reasoning text" on Claude Opus 4.7 produces a 400 error.

The form emits an invalid Messages API combination:

```json
"thinking": {"type": "disabled", "display": "omitted"}
```

`display`, which sets the text that thinking blocks hold, belongs only to the `"adaptive"` and `"enabled"` types. Sent with `"disabled"` or `"between_tools"`, it returns a 400 error, and those two types take no other fields. The second optional field, `block_binding`, also goes only with `"adaptive"` and `"enabled"`. It is part of preserved thinking and needs the `thinking-binding-controls-2026-08-01` beta.

The form should drop both fields when reasoning is off, or send a valid pair:

```json
"thinking": {"type": "adaptive", "display": "omitted"}
```